An operations manager would like to type a company name at the end of the day and find a complete research report waiting in the morning, with no steps in between.

The initiating-coverage skill in Anthropic's financial-services repository does not work that way. It does not support running all five tasks (company research, financial modeling, valuation, chart generation and report assembly) automatically in sequence. Each task must be explicitly requested and verified. The skill gives four reasons: quality control at each stage, the ability to review outputs before proceeding, flexibility to pause and resume the workflow, and clear verification of prerequisites. In practice the manager asks for one task, receives its output, and then asks for the next. If she requests the full pipeline, Claude is instructed to list the five tasks and ask which to start with.